**Q: CID from a regulator. Same as a civil subpoena in subpoena-triage?**

It is a separate category. CID stands for civil investigative demand, and the subpoena-triage skill in Anthropic's litigation-legal plugin (claude-for-legal repository) describes it as a regulatory demand from bodies such as the FTC, SEC, DOJ or a state attorney general. In the skill's words, a CID has "Different rules, different posture; often more deferential but also more consequential." It is one of the five types that the skill uses when classifying a served subpoena, and its specifics must be confirmed against the applicable rule that the skill has Claude research first.